In an electric-vehicle charging app, the station-finder agent has a retry rule: if a reply doesn't open with reasoning, discard it and ask again. Simple questions trigger the rule often. The agent uses Python, the Claude API and `claude-opus-5-6` with adaptive thinking.

The rule should go. With adaptive thinking, `claude-opus-5-6` can skip the thinking block when the next step is obvious, so a response may hold a tool call with no thinking ahead of it. Code that dispatches on each block's type and stores the response whole covers both cases:

```python
for block in response.content:
    match block.type:
        case "thinking" if block.thinking:
            print(block.thinking)
        case "tool_use":
            print(block.input)
        case "text":
            print(block.text)
messages.append({"role": "assistant", "content": response.content})
```

When no thinking block arrives, the first case never matches and the rest proceeds normally.